**Leaving Claude Code alone without a stalled approval question**

Marta starts a long refactor in Claude Code before lunch and returns to find that nothing has moved, because a tool call was waiting for her approval. She would accept Claude skipping that action if the rest of the work went on.

The setting that fits is `permissions.denyInsteadOfPrompting`, added in Claude Code 2.1.319 (November 6, 2026). A permission prompt is the question Claude Code asks before it runs a tool call that needs approval. Under this setting, a tool call that would have waited on such a prompt is denied, and the turn continues.

The setting does not approve anything on Marta's behalf, since the call in question is refused. It covers terminal sessions, subagents and teammates, so work that Claude has handed to a subagent follows the same rule as her main terminal session.